**`z.infer` in a TypeScript MCP server**

`z.infer` is the zod utility that derives a TypeScript type from a schema. In a Model Context Protocol (MCP) server written with the TypeScript MCP SDK 2.0.0 or higher, it is applied to a tool's output schema, the zod object that tells clients what shape of data the tool returns. The compiler then checks that the tool code returns matching data. The example weather server derives two types:

```typescript
type Alert = z.infer<typeof alertsOutputSchema>["alerts"][number];
type Forecast = z.infer<typeof forecastOutputSchema>;
```

`Forecast` covers the whole `get_forecast` result, while `Alert` is a single item of the `alerts` array from `get_alerts`.